Every string that Priya's shell script pulls from Anthropic's command-line tool arrives wrapped in JSON quotation marks. She has been piping each value through an extra cleanup step to strip the quotes before storing it in a variable, and that step breaks whenever the text contains an escaped character.

The `ant` CLI has an option for this. Version 1.3.0, released on 2026-04-23, added `--raw-output`, which prints raw (non-JSON) strings. Its short form is `-r`, and the two spellings name the same option. Priya can add `--raw-output` or `-r` to the `ant` command in her script and remove the quote-stripping step. She should first confirm that the machine running the script has `ant` CLI 1.3.0 or later, because versions 1.0.0 through 1.2.0 came before the option was introduced.